A math-homework tutor has an "undo" habit built into its backend: it rewords the student's earlier messages for clarity and deletes turns it considers dead ends before each call to the Claude API. While hunting for latency gains, the developer notices how much of the code edits past history.

Those edits matter for two reasons. An edit to anything already sent can restart the prompt cache, which raises time to first token. Separately, under preserved thinking the Claude API checks some edits made to conversation history, so an application whose code changes earlier turns may need a preserved-thinking migration.

The developer lists every place where the backend alters earlier history and compares that list with the edits the API checks under preserved thinking. Where the product allows it, new content gets appended and earlier turns are left alone.